**Using `/status` to check for managed settings that block a plugin**

`/status`, run inside a Claude Code session, helps confirm whether your organization may be blocking a plugin folder in `~/.claude/skills/` or a project's `.claude/skills/`. Read the `Setting sources` line. If it includes `Enterprise managed settings`, ask your administrator whether `strictPluginOnlyCustomization`, `strictKnownMarketplaces`, or `blockedMarketplaces` applies to you. Otherwise, look at other causes, such as launching from a subdirectory or working in a folder you haven't trusted.